**I ran `/feature-dev` on our big repo and the exploration agents are taking ages. I'm guessing that's expected on a large codebase and not a sign something is broken?**

Your guess matches the plugin's own guidance. The troubleshooting guide in the README of the Feature Development Plugin (feature-dev), part of Anthropic's `claude-plugins-official` repository, has an entry titled "Agents take too long" that covers slow code exploration or architecture agents. It says the slowness is normal for large codebases.

The entry makes two further points. The agents run in parallel when possible; Phase 2, for instance, launches 2-3 `code-explorer` agents at once, each looking at a different aspect of the code. The README also argues that the thoroughness pays off in better understanding of the codebase.